**`message-threads-2026-08-12`**

`message-threads-2026-08-12` is the beta flag that enables message threads on the Claude API, the feature that stores a conversation on the server so it need not be resent. The Claude Cookbook's Python latency optimization notebook passes it in the `betas` list on every threaded Messages request, both the call that creates a thread and the calls that continue it. Below, `timed_stream` is that notebook's own helper for sending a streamed request and timing it.

```python
THREADS = "message-threads-2026-08-12"
m, marks = timed_stream(betas=[THREADS], **request)
```